While debugging a warehouse inventory assistant, an engineer notices two oddities. One Claude API request failed with a 5xx status and was never repeated, and on other failures the pause before the next attempt varied in length.

Response headers can explain both. The Anthropic Python SDK normally decides whether to retry from the status, and 5xx errors are on its list. When a response carries an `x-should-retry` header, whose value is `true` or `false`, that header takes priority over the status code. A `false` value therefore stops a retry that the status alone would have triggered.

The pause has its own rule. If a `retry-after` header is present, the SDK waits for the time it specifies. Otherwise it applies a short exponential backoff, meaning a delay that grows between attempts. The engineer needs no code to get either behavior.